**A branch in our code stopped running after we bumped `anthropic` from 0.x to 1.x in Python. It's guarded by `isinstance(s, anthropic.AsyncStream)`, and `s` comes from the `messages.stream()` helper. What changed?**

Your check relied on a compatibility shim that 1.x removed. In 0.x, the shim let `isinstance(x, anthropic.Stream)` match objects from `client.messages.stream()`, and it came with a `DeprecationWarning`. Version 1.x took out both the shim and the warning. The `Stream` check and its `AsyncStream` counterpart now return `False` for those objects, which is why the branch is skipped.

Point the check at the helper's own class:

```python
from anthropic.lib.streaming import AsyncMessageStream

if isinstance(s, AsyncMessageStream):
    ...
```

Synchronous code uses `MessageStream` from the same module.